Anthropic's "Tutorial: Build a tool-using agent" for the Claude API builds a calendar-management agent in five rings, each a complete, runnable program that adds one concept to the one before. It opens with a single hardcoded tool call using `create_calendar_event`. It then grows into a production-shaped agent that copes with multiple tools, parallel tool calls and errors. The fifth ring discards the hand-written loop and uses the SDK tool runner, which in Python is `client.beta.messages.tool_runner()` in the beta namespace.